Anomaly checks based on punch times cannot run on a timesheet that shows nothing but totaled hours. In that situation Claude goes ahead with the totals and informs the owner that those checks are off. Where in and out punches do appear alongside totals, the hours are recalculated from the punches anyway. Both instructions for uploaded sheets come from payroll-prep, a skill in Anthropic's Small Business plugin.